**Viewing Anthropic Python SDK spans without an observability platform**

You can check OpenTelemetry tracing locally, with no observability platform yet, by printing spans to the console. The Python program below sends one message to `claude-opus-5-6` and displays a single span named `anthropic.messages.create`.

```python
from anthropic import Anthropic
from opentelemetry import trace
from opentelemetry.sdk.trace import TracerProvider
from opentelemetry.sdk.trace.export import ConsoleSpanExporter, SimpleSpanProcessor

provider = TracerProvider()
provider.add_span_processor(SimpleSpanProcessor(ConsoleSpanExporter()))
trace.set_tracer_provider(provider)

client = Anthropic()
message = client.messages.create(
    model="claude-opus-5-6",
    max_tokens=1024,
    messages=[{"role": "user", "content": "Hello, Claude"}],
)
```

The request is a normal Anthropic SDK call. What does the printing is `ConsoleSpanExporter`, attached through `SimpleSpanProcessor` to the tracer provider (the object that creates spans) that `trace.set_tracer_provider()` registers.